**Are the effort recommendations for Claude Fable 5 and Claude Fable 5.1 identical, or is there a difference I should know about?**

They share a starting point and differ at the edges. Effort (`output_config.effort` in the Messages API) trades thoroughness against token use. Both models default to `high`, and that is where you should begin.

| Direction | Claude Fable 5 | Claude Fable 5.1 |
| --- | --- | --- |
| Step up | `xhigh` for the most capability-sensitive workloads | `xhigh` or `max` for the most capability-sensitive agentic and coding work |
| Step down | `medium` or `low` for routine work | `medium` or `low` for routine or latency-sensitive work, once evals show quality holds |

Claude Fable 5.1 supports all five levels, from `low` through `max`. On Claude Fable 5, `high` is the right start for most tasks.